**Q: Where exactly does `inference_geo` go in a Python call? I was about to tuck it inside the message dict next to `role` and `content`.**

Move it up a level. In the Anthropic Python SDK, `inference_geo` is a keyword argument of `client.messages.create`, sitting beside `model`, `max_tokens` and `messages`:

```python
client = anthropic.Anthropic()

response = client.messages.create(
    model="claude-opus-5-6",
    max_tokens=1024,
    inference_geo="us",
    messages=[
        {"role": "user", "content": "Summarize the key points of this document."}
    ],
)
```

This Messages API call asks for inference on `claude-opus-5-6` to run only in US-based infrastructure. Passing `"global"` instead allows any available geography. The parameter requires a Claude 4.6 or later model, and the value has to be among the geos that your workspace allows. If either condition fails, the API returns a 400 error.